A person moving to Claude from another AI provider cannot currently bring their conversation history along, because Claude has no import for it at this time. What can be carried over is memory. Users on the Free, Pro, Max, and Ultra plans are able to move memory from the other provider into Claude with the memory import feature.